Sales reps at Nadia's software company keep asking Claude for purple gradient headers, although the brand palette forbids them. Nadia, the brand manager, wants such requests stopped, and she wants the reps to understand why without messaging her.

She should define the failure case when she asks Claude Cowork to build the brand skill, the reusable /on-brand command made from her brand docs. The phrase to include in the prompt is "refuse off-brand patterns with a short reason." That instruction is what makes the skill enforce the rules rather than suggest them. The short reason does a second job, because it teaches whoever gets refused: a rep who asks for the purple gradient receives a refusal along with a brief explanation.